Two error checks stand between a streaming request and the finished reply in the Claude API Go SDK. One happens on every pass of the `for stream.Next()` loop, where the current event is added to an empty-at-first `anthropic.Message`. The other happens once, after the loop, on `stream.Err()`. A service that streams a product description and then stores it whole reads the result from `message.Content`, which was filled by `message.Accumulate`.

```go
stream := client.Messages.NewStreaming(ctx, params)
defer stream.Close()

message := anthropic.Message{}
for stream.Next() {
    if err := message.Accumulate(stream.Current()); err != nil {
        return err
    }
}
if err := stream.Err(); err != nil {
    return err
}
fmt.Println(message.Content)
```